A test-automation engineer launches the MCP Inspector web client from a script and wants that script to find leftover connections and end them, something she has been doing by restarting the whole Inspector.

The web backend holds each connection as a session and exposes the list and the terminate action as routes:

```
GET /api/mcp/sessions
DELETE /api/mcp/sessions/<id>
```

The first lists the sessions, and the second terminates the one with the given ID. Terminating closes the session's connection, which ends its stdio server process, and a tab still attached to it is told the connection was terminated. Like every other `/api` route, both require the session token, a per-launch token that exists because the backend can spawn processes on the machine. For a scripted launch she sets the `MCP_INSPECTOR_API_TOKEN` environment variable to pin a known token.